A fictional nonprofit's data supplies the demonstration material in one of Anthropic's sessions for nonprofit staff, and those attending do the first step together with the people presenting. They are also told to arrive with whichever piece they have due, which Anthropic's description says is the year-end appeal for most of them. The session set up this way is the webinar "Claude for Nonprofits: A Staff Guide to Making Claude Useful on Day One".